A property-management app drafts replies to tenant maintenance requests with Claude. Its backend obtains a token from Okta without trouble, but trading that token for Anthropic access fails with `Authentication failed` and nothing more. The developer keeps adding logging in the hope of finding detail in the response.

The response is opaque. In Workload Identity Federation, where an Okta JWT is exchanged for a short-lived Anthropic access token, a failed exchange can come back as a `401` `authentication_error` whose message is `Authentication failed`. The reason for the denial is shown elsewhere, on the authentication history page in the Claude Console:

`https://platform.claude.com/keys/workload-identity?tab=history`

He should open that page and read the deny reason. With Okta, the most common cause on the provider's side is an `issuer_url` mismatch, so the registered issuer is a good thing to compare next.